The `safeguards-data/` prefix, in Enterprise Frontier Safeguards (beta) customer-owned storage on Amazon S3, is covered by five of the seven IAM roles that give Anthropic access to your bucket. For `ingest`, `read`, `maintenance`, `media-erasure`, and `verify`, the permissions that a role has on a prefix also apply to the same prefix under `safeguards-data/`, such as `safeguards-data/slab/`. The bucket's lifecycle rules and its bucket policy cover those nested prefixes as well.